# How to block Purview-labeled content in the local Microsoft 365 connector

These steps keep Claude from reading or changing items that carry chosen Microsoft Purview sensitivity labels when it works through Claude Desktop's local Microsoft 365 connector.

**1. Update Claude Desktop.** File checks begin in version 2.37337.1 and email checks in 5.1231.0. Versions older than 2.37337.1 ignore the list. Devices on the `staggered` release channel receive releases later.

**2. Collect GUIDs.** Labels are listed by GUID, not by name. In Security & Compliance PowerShell, run:

```powershell
Get-Label | Format-Table DisplayName, Name, Guid
```

Note the GUID of every sublabel you want blocked, because a parent label's GUID doesn't cover them.

**3. Add the labels.** In the in-app configuration window or the Enterprise Admin Console, go to **Connectors** and open the Microsoft 365 server. For each label, click **Add** under **Sensitivity labels**, paste the GUID into **Label GUID**, and confirm that **Effect** is `block`. The list accepts up to 48 labels. The entry's `tenantId` has to be your tenant's GUID; `common`, `organizations`, and `consumers` aren't accepted alongside a list. Repeat this step for every local Microsoft 365 entry, since each list applies to its own entry only.

**4. Wait for the list to load.** Claude Desktop 20.24353.0 or later applies it at the app's next configuration check, with no restart. Earlier versions apply it on restart.

**5. Test on one device.** Ask Claude to read one file with a listed label and one without. A working list stops the first read and permits the second. Then open `mcp-server-office365-builtin.log` in Claude Desktop's logs directory and find the line containing `"event":"local_label_policy_loaded"`. Its `"labelCount"` value is the number of labels you listed.